**Session retention in third-party Claude Desktop deployments**

Two settings, `chatSessionRetentionDays` and `coworkSessionRetentionDays`, govern how long idle chats and Cowork tasks last in a third-party (3P) deployment of Claude Desktop. Version 6.28899.2, released on 2026-11-19, changed three things about them.

The first change concerned what counts as activity. In earlier versions, an idle chat or Cowork task lasted one more period each time a person turned a connector or tool on or off. That extension ended, and renaming, pinning or moving an item to a project stopped counting as activity too. Sending a message still counted. The same rule applied to the Free up space feature.

The second change affected data already on the computer. Soon after updating, the app could permanently delete idle chats, together with their artifacts, and Cowork tasks that older versions had kept. An administrator who wanted to keep them had to act before the update and set all three retention periods to 3650 days in the configuration that sets them.

The third change reached folders that the app has no record of. A chat or Cowork task can leave such a folder behind, for example when the app stops in a task's first seconds. When both settings were set, the app could delete these folders as well, once a folder was unchanged for the longer of the two periods. With `chatSessionRetentionDays` at 30 and `coworkSessionRetentionDays` at 90, for instance, a leftover folder became eligible after 90 days without a change.